**From MCP message passing to production deployment**

Implementing Model Context Protocol (MCP) servers and clients involves topics that start with basic message passing and extend to strategies for deploying in production. One Claude Academy course spans that range, opening with "Core MCP features", continuing with "Transports and communication", and closing with "Assessment and next steps". That course is named "Model Context Protocol: Advanced topics".